# Review comments on a Claude apps gateway change

The author wants to hide the 1M context option in Claude Desktop's model picker and to block non-Claude Code clients, both in one edit to `gateway.yaml`:

```yaml
models:
  - id: corp-sonnet
    upstream_model:
      bedrock: arn:aws:bedrock:us-east-2:123456789012:application-inference-profile/sonnet-5-prod
  - id: corp-sonnet[1m]
    upstream_model:
      bedrock: arn:aws:bedrock:us-east-2:123456789012:application-inference-profile/sonnet-5-prod

managed:
  require_loaded_settings: true
  policies:
    - match: {}
      cli:
        env:
          CLAUDE_CODE_DISABLE_1M_CONTEXT: "1"
          CLAUDE_CODE_GATEWAY_HINT_HEADERS: "1"
```

**`corp-sonnet[1m]`: delete this entry.** `CLAUDE_CODE_DISABLE_1M_CONTEXT: "1"` sits in the right place, the `env` block under the policy's `cli` key. The gateway keeps serving any listed entry whose `id` ends in `[1m]`, though, so the entry has to go as well.

**Scope of the 1M variable.** It isn't limited to Claude Desktop. Terminal sessions of every developer this policy matches receive it too, so please say so in the change description.

**`require_loaded_settings`: move it to a later deploy.** `CLAUDE_CODE_GATEWAY_HINT_HEADERS` should ship first, followed by an hour's wait so open sessions load it. Developers should already have updated by then, because Claude Code before v2.1.340 asks the user to approve that variable and exits on a refusal.

**Requirements.** The setting needs one or more policies with Claude Code settings, which this file has. It also needs Claude Code v2.1.340 or later on all gateway replicas, so please confirm the version on each one.

**Wording in the description.** "Blocks all other clients" overstates the effect. The gateway answers `403` to model requests missing a header that Claude Code sends once managed settings have loaded. That stops most other programs, and one that copies the header passes.